# Code review: a PHP client for Claude in Amazon Bedrock

**Change under review.** A PHP service calls Claude Opus 5.5 through Amazon Bedrock's `bedrock-mantle` endpoint. The author configured the PHP SDK's standard client, `Anthropic\Client`, with `baseUrl` set to `https://bedrock-mantle.us-east-1.api.aws/anthropic` and a Bedrock bearer token passed as `apiKey`. The description says production will authenticate with SigV4, which is AWS request signing.

**Comment 1: the configuration is valid for tokens.** Pointing the standard client at `https://bedrock-mantle.{region}.api.aws/anthropic` and supplying the bearer token as the API key is a supported way to reach Claude on this endpoint. The option names `baseUrl` and `apiKey` are the right ones for PHP.

**Comment 2: it cannot do what production needs.** That route handles bearer-token authentication and nothing else. For SigV4, the PHP SDK requires `MantleClient` from the `Anthropic\Bedrock` namespace. Please install `anthropic-ai/sdk` and `aws/aws-sdk-php` with Composer and switch to this:

```php
use Anthropic\Bedrock\MantleClient;

$client = new MantleClient(awsRegion: 'us-east-1');

$message = $client->messages->create(
    model: 'anthropic.claude-opus-5-5',
    maxTokens: 1024,
    messages: [
        ['role' => 'user', 'content' => 'Hello, Claude'],
    ],
);

echo array_find($message->content, fn ($block) => $block->type === 'text')->text;
```

**Comment 3: watch the environment.** No credentials are passed to the constructor here. In that case `AWS_BEARER_TOKEN_BEDROCK` takes priority over the AWS credential chain, which includes `AWS_ACCESS_KEY_ID`, `AWS_SECRET_ACCESS_KEY` and `AWS_SESSION_TOKEN`. Leave the token variable unset in production if the AWS credentials are meant to be used.